**Since `anthropic` Python SDK 1.x hands back `httpx2` objects, I'm about to write an adapter that converts them into `httpx` ones for our existing error reporting. Sound plan?**

Skip the adapter. `httpx2` is an API-compatible fork of `httpx`, and its types carry identical attributes. Code that only reads values from what the SDK returns keeps running unchanged. That covers `APIStatusError.response`, `APIConnectionError.request`, and `.http_response`, `.headers` and `.url` on raw and streaming responses.

The breakage is limited to code that refers to the old classes by name. An `isinstance` check against `httpx.Response` now tests the wrong class, and an annotation naming it describes the wrong type. Point those at `httpx2`:

```python
import httpx2

def is_sdk_response(obj) -> bool:
    return isinstance(obj, httpx2.Response)
```

Once those checks and annotations are updated, the reporting logic itself needs no changes for this part of the upgrade.